Before approving a new plugin, an engineering lead whose team maintains several OpenUI5 applications wants to see exactly which operations it would give Claude. The SAPUI5 MCP Server plugin in the Claude marketplace, an MCP server for SAPUI5/OpenUI5 development, lists ten tools:

```
get_guidelines
run_ui5_linter
get_api_reference
get_project_info
create_ui5_app
get_version_info
get_integration_cards_guidelines
create_integration_card
run_manifest_validation
get_typescript_conversion_guidelines
```

Six names begin with `get_`, two with `run_` and two with `create_`. The lead can compare them with the plugin's stated purposes, which are creating and validating apps, accessing API docs, and getting development guidelines. The two `create_` tools are `create_ui5_app` and `create_integration_card`, and the two `run_` tools are `run_ui5_linter` and `run_manifest_validation`. Three tools have "guidelines" in their names: `get_guidelines`, `get_integration_cards_guidelines` and `get_typescript_conversion_guidelines`.